v0 MCP is the official MCP server that Vercel provides for v0, which is Vercel's AI app builder. In the Claude marketplace it appears under the short name "v0", and its listing carries the tagline "Build Full-Stack Web Apps with AI". The same listing includes an "Add to Claude" link alongside its description of the server and the names of the server's tools.